Nadia moved her translation job to the company's servers after its Claude API calls started failing in Claude Code cloud sessions. The job works again, but her Claude Console key is still scattered around the places those sessions read.

The calls failed because, starting the week of December 14, 2026, Anthropic-hosted sessions with **None** or **Limited** network access block some calls made with another organization's credential, which includes Console keys. After moving the program, Nadia removes the key so sessions stop using it. She clears it from three places:

* The cloud environment's variables and its setup script, which runs before Claude starts working. For a shared environment, she asks an Owner to do this.
* The prompts of her cloud scheduled tasks.
* The `.env` files and repositories that sessions use.